# Troubleshooting: an MCP App does not show up in Claude

An MCP App is interactive UI that an MCP server renders in a Claude conversation. When things work, you connect the server, prompt Claude to use it, and the app renders inline. With the customer segmentation example server connected in Claude Desktop, for instance, a request to show recent customer data is a suitable prompt.

**Claude asks for permission to display the app.** Answer the prompt by clicking **Allow once**, or choose **Always allow** if you trust the server.

**The tool runs, but no app appears.** The "Troubleshoot MCP Apps" guide lists what to check in this case.

**Claude shows an error after you set `ui.domain`.** The `_meta.ui.domain` field names the sandbox origin that serves your app. Claude's format is the first 32 hex characters of the SHA-256 of your MCP server URL, with `.claudemcpcontent.com` added at the end. You can recompute the expected value with Node and compare it with the one you set. Put your own server URL in place of `https://example.com/mcp`:

```shell
node -e 'const yourServerUrl = "https://example.com/mcp"; console.log(require("crypto").createHash("sha256").update(yourServerUrl).digest("hex").slice(0,32) + ".claudemcpcontent.com")'
```

Run without changes, the command prints `c3d80a4ed901ee05b21755a88273b4a4.claudemcpcontent.com`, the value for the sample URL. "Troubleshoot MCP Apps" is also the guide to consult for this error.

**You want to report a problem with MCP Apps.** Open an issue on the modelcontextprotocol/ext-apps GitHub repository, or send an email to mcp-apps@anthropic.com. Both channels also accept suggestions for changes.